A freelance developer runs two projects in Claude Code Projects, one for a payments backend and one for its docs site. Last month she let Claude pass notes between them and clicked **Always allow**. The docs work now has a different focus, and she wants the cross-talk to end.

Projects, in public beta, are ongoing conversations where Claude runs parallel threads, and each has a switch for this. At claude.ai/code or in the desktop app, she opens **Project settings > General** and turns off **Let this project and other projects message each other**. Doing so also clears the project's **Always allow** choices for messages, so her earlier approval is gone.

Messages between projects are available on Pro, Max, and Ultra plans. On Team and Enterprise plans, an Owner first has to turn on **Messages between projects** at **Organization settings > Projects**.